**Q: After I hand over the tax-prep packet, how does my accountant know what's still left to do?**

The deliverable ends with a list written for that purpose. The tax-prep skill in Anthropic's small-business plugin tells Claude to finish with a next-steps checklist for the accountant that covers four things. The first is missing W-9s to collect. The second is assumptions to verify, such as the bracket or business type used in the estimate. The third is open book items that could move the number. The fourth is the deadlines to hit. In the default HTML cover page, the accountant checklist is shown as rows.